An engineer at an online tutoring company is about to update the Zoom library in the lesson app and wonders what to read before touching anything.

The SDK Upgrade Guide in the partner-built Zoom plugin, part of Anthropic's knowledge-work-plugins repository on GitHub, answers with one rule: before any upgrade, always check the official Zoom changelog. Its primary URL is https://developers.zoom.us/changelog/.

The guide lists what the changelog holds: the latest SDK versions and their release dates, breaking changes and deprecations, new features and improvements, and bug fixes and security patches. Reading it tells the engineer which release is current and whether the move will break existing calls. The guide also gives product-specific pages, https://developers.zoom.us/changelog/meeting-sdk/ for the Meeting SDK and https://developers.zoom.us/changelog/video-sdk/ for the Video SDK.